**Moving the executor from Haiku to Opus**

*We're switching our executor from Claude Haiku 4.5 to `claude-opus-4-8`. I assume I should paste in Anthropic's Opus checkpoint prompt on day one?*

Hold off. Anthropic's guidance for Opus executors in general is that they typically call the advisor tool (beta on the Claude API; it lets the executor consult a higher-intelligence model mid-generation) at an appropriate rate with no extra prompting. The checkpoint block, which requires a consult before the first file write, edit, or state-changing bash call, is a remedy for observed under-calling and should not be a default.

Run your workload first. Add the block only once you have seen Opus skip the advisor on tasks where a consult would have helped; in testing, a close variant caused over-calling on tasks whose first action needs no planning.